`run_evaluation` gets its example invocation near the end of the Claude Cookbook "Tool evaluation" notebook (September 10, 2025). The Python code first builds a `tools` list containing only `calculator_tool`, the definition of the notebook's calculator. It passes that list along with the path `evaluation.xml`, stores the returned report string in `report`, and prints it.

```python
tools = [calculator_tool]

report = run_evaluation(eval_path="evaluation.xml", tools=tools)

print(report)
```